To look up an existing agent memory store from a Terraform configuration, you supply the store's ID, a string of the form `memstore_...`, as the argument `memory_store_id`. No other argument is required. The lookup is performed by the `anthropic_beta_memory_store` data source, part of the public-beta Anthropic Terraform provider that `terraform init` installs for configurations using `source = "anthropics/anthropic"`, the provider's official address.

```hcl
data "anthropic_beta_memory_store" "lookup" {
  memory_store_id = "memstore_..."
}
```